The Claude Admin API's IP allowlist endpoints (beta) are subject to the allowlist that they manage. While it is on, send requests to them from an address that is on the list. IPv4 and IPv6 are covered separately, each by its own range: an entry like `198.51.100.0/24` covers IPv4 addresses, and IPv6 traffic needs an entry like `2001:db8::/48`.